`watchPaths` is one of the fields a Claude Code SessionStart hook can return in `hookSpecificOutput`. It holds an array of paths, which must be absolute, and Claude Code watches them for FileChanged events, another hook event, during that session. SessionStart hooks run when a session starts or resumes, so the watch list is supplied at that point.

```json
{
  "hookSpecificOutput": {
    "hookEventName": "SessionStart",
    "watchPaths": ["/Users/me/project/src/auth.ts"]
  }
}
```